**Breaking in while Claude works**

A way to break in without halting Claude's work is still being explored for Claude Science in Claude. People used to typing `/btw` in the standalone Claude Science app won't find it after moving, because side chats as a whole, `/btw` among them, haven't been made available in Claude yet.